In Claude API OpenTelemetry setup, *destination* is the name for the configuration that says where spans go. It holds two kinds of information: the OTLP endpoint of your observability platform, and the way the API authenticates with that endpoint. An organization receives spans by adding one. Have credentials for the endpoint ready when you create it, for example an API key for the observability platform.